For a non-disclosure agreement to be cleared for signature, it has to meet all of a team's playbook positions and contain nothing that the playbook treats as a RED, stop-and-call-legal problem. Claude is to verify the checks one by one in `~/.claude/plugins/config/claude-for-legal/commercial-legal/CLAUDE.md` first. An NDA that passes this test gets the GREEN label from nda-review, the NDA triage skill of the commercial-legal plugin in Anthropic's claude-for-legal GitHub repository.